**Mentoring conversation: why Claude Enterprise replaces a compromised MCP tunnel outright**

*Junior:* A backup of our tunnel host's `data/` directory sat in an open bucket for a day. I can't prove anyone downloaded it. Is that an incident?

*Senior:* Yes. The test is whether it could have been exposed. That directory can hold the private key of our certificate authority (CA) or our server certificate, and so can the `mcp-tunnel` Secret. Possible exposure of either container, or of either key directly, starts the compromise response.

*Junior:* What can someone do with a key?

*Senior:* Paired with the connect token from our tunnel stack, it lets an intruder stand up a proxy that Anthropic trusts and read our requests. The response is to shut the tunnel down and replace it.

*Junior:* Suppose nothing leaked that we know of, but the tunnel lists a CA I don't recognize.

*Senior:* Check the CA fingerprint of each install. If, after that, nobody can account for a CA or a token on the tunnel, the same response applies.

*Junior:* Can we archive the tunnel and bring it back when the investigation clears us?

*Senior:* No, archiving is permanent. We add our connectors again afterward, and their URLs are new.

*Junior:* Then I'd rather shut off our stack while we decide.

*Senior:* Don't. The Owner archives first. If our stack goes down earlier, an attacker's tunnel client could be the only one still connected. Once the tunnel is archived, we stop the stack immediately, open calls included.